"Packaging not stated" is only a complaint. Compare the fuller version: "Packaging not stated — anodized parts ship with interleaving and that is unpriced if we do not know; it should have been on the customer's terms page". Adding why the gap matters and where the value belonged makes it actionable, producing a question that the registers reference of Anthropic's Claude for Manufacturing plugin says answers itself half the time. The plugin's customer-inquiry-intake skill therefore records both details, along with the line and the field, in every entry of its missing register, the list of unstated fields.